There is no undo for the third step of removing a Claude Enterprise MCP tunnel, and it cuts off the tunnel's clusters and hosts. It also does nothing to the tokens, so an Owner or Primary Owner first uses **Revoke** in each token's three-dot menu, in both **Setup tokens** and **Connect tokens**. The tunnel's page opens from https://claude.ai/admin-settings/tunnels (**Organization settings > Tunnels**), and the top three-dot menu holds the irreversible action, **Archive**.